**If I tick "Skip issuer metadata validation" in the MCP Inspector, doesn't that switch off all issuer checking for every server I test?**

It does neither. The setting applies to one server at a time, and the Inspector never turns it on for you. You check it in Server Settings → OAuth Settings, or set `oauth.skipIssuerMetadataValidation` for that server in the catalog file.

Its scope is also narrow. It relaxes metadata discovery only, meaning the rule that the authorization server's metadata `issuer` must equal the URL it was fetched for. The RFC 9207 `iss` check on the authorization response still runs.

Use it only for an authorization server you trust that publishes a non-matching issuer. One exception applies: while **Resource AS Expected Issuer** (`oauth.expectedIssuer`) is set for the server, the skip setting is ignored.